Moving from the default Node.js 22 to the newer installed version takes one shell command in a `cloud` environment of Claude Managed Agents (beta). Nothing has to be downloaded, since Node.js 24 is already in the sandbox, as are Bun, pnpm, Yarn and npm. The change applies to the current shell, and the command that makes it is `source use-node-24`.

```bash
source use-node-24
```